**`footerLinksRegexes` setting in Claude Code**

`footerLinksRegexes` is a Claude Code setting that version 2.1.176 added on June 12, 2026. It provides link badges in the footer row, and those badges are matched by regex (regular expression). The release made the setting configurable in two places, which are user settings and managed settings.